# Review of a Rollout Plan: Asana for Claude Tag

A teammate drafted this plan:

> 1. Generate an Asana service account token.
> 2. Stand up an MCP server for Asana, or have someone share their claude.ai Asana connector.
> 3. Save the connector, then restrict it to the product team's channel.
> 4. Test in yesterday's planning thread.

**Step 1 needs a different token.** A service account token has access across the whole Asana organization, and Asana advises avoiding it. Use a personal access token from a seat dedicated to Claude.

**Step 2 can be deleted.** The Claude Tag Asana connector calls Asana's HTTP API. It isn't an MCP server, and it isn't a member's personal claude.ai connector. The admin adds it at **Organization settings > Claude Tag > Claude's connectors** by clicking **Add**, selecting **Asana**, filling in the form, and clicking **Connect**.

**Step 3 is in the wrong order.** This is the first Asana credential added from the **Claude's connectors** tab, so saving it switches it on in every workspace and channel immediately. Work out the narrower reach before clicking **Connect**.

**Step 4 uses the wrong thread.** Verification belongs in a new thread, in a channel where the connector is on:

```text
@Claude what can you access from this channel?
```

A live connector puts Asana in the list. New threads get the connector automatically, whereas yesterday's thread requires asking Claude to use Asana by name.